Getting a custom skill into the hands of a Managed Agents agent on Claude Platform involves two APIs with separate jobs. Creating, listing, fetching and deleting the skill or its versions happens in the Skills API, whose paths start with `/v1/skills`. Attachment happens on the agent definition: the developer lists the skill's Skills API ID in the `skills` array passed to `agents.create()`. A TypeScript SDK example of that second step:

```ts
const agent = await client.beta.agents.create(
  {
    name: "Financial Agent",
    model: "claude-opus-5-6",
    system: "You are a financial analysis agent.",
    skills: [
      { type: "custom", skill_id: "skill_abc123", version: "latest" },
    ],
  }
);
```